Days before launch, a QA engineer at an online fitness studio reviews the code behind its live video classes, which uses Rivet with Zoom. She notices that the video part takes a client ID and secret with the same field names she associates with OAuth, and she asks which credentials really belong there.

The field names can mislead. The Rivet SDK reference in the partner-built Zoom plugin for Claude notes that the constructor of Rivet's `videosdk` module uses `clientId`/`clientSecret` fields, but those fields map to Video SDK credentials for the app type being configured. The names alone do not tell her what to supply.

The reference advises one step: "Validate with current Video SDK credential model before release." She therefore checks the values passed as `clientId` and `clientSecret` against the current Video SDK credential model for the studio's app type, and she does so before the launch.